After installing a new release of self-hosted Claude Managed Agents, you may want Claude to assist with server configuration, with operating the server, or with application code that talks to it. The way to prepare Claude for that is to have it read the guide for the version you installed. No separate search is needed, because the release's own archive contains that version's operator guide under the name `operator-guide.md`.